Developers who want an agent to run code without hosting anything can let Anthropic supply the container. Each new session then starts in a fresh Linux container of its own, isolated and preloaded with common languages, databases, and utilities. The developer still picks which network rules apply and which additional packages get installed. In Claude Managed Agents (beta), this Anthropic-operated option is called a cloud environment.